**Project tags request blocked because of where it came from**

An organization's IP allowlist applies to project tags calls in the Claude Admin API, a beta feature. When a call originates from an address outside the allowlist, it is refused, and the fix is to make the call again from an address that the allowlist permits. The refusal is a `403` error carrying the code `ip_not_in_allowed_range`.